**We archive records exported from the Compliance API. What should we save alongside them to show where each one came from?**

For chain of custody, which is the documented trail of a record's origin and handling, store provenance metadata with the records you export from Anthropic's Compliance API. Four items belong in it:

- The source endpoint, for example `/v1/compliance/activities`.
- The query parameters used, such as `limit=5000` and the `before_id` cursor.
- The timestamp of the export run.
- A content hash of each record.

The hash applies per record, not once per run. Plan to compute it yourself during export, because the Compliance API list endpoints do not return a checksum.